`trigger_context.type` is set to `"manual"` for a run started through RunDeployment in Claude Managed Agents (beta). RunDeployment fires a scheduled deployment (an agent on a cron schedule) immediately:

```
POST /v1/deployments/{deployment_id}/run
```

Such a run is recorded like any other trigger attempt. The platform writes a `deployment_run` record with a `drun_` ID, carrying the `session_id` of the created session or an `error.type`, exactly as it does when the cron schedule causes the trigger.